**Q: Here's my plan: upgrade to Anthropic's Go SDK 2.0.0, but keep sending an API version other than 2026-10-21 so that the upgrade can't break anything. Will that spare me the breaking changes?**

It will not spare you the SDK's own changes. Anthropic's changelog states that the new major SDK and ant CLI versions released with API version 2026-10-21 "carry breaking changes of their own," and that this holds whichever API version you send. A breaking change is one that can stop existing code from working as before. These changes belong to the releases themselves, so Go SDK 2.0.0 brings them regardless of the API version chosen. The same is true of the other new majors, including Python SDK 2.0.0, Java SDK 3.0.0 and ant CLI 2.0.0.